**Q: My understanding is that after signing the CLA for the Anthropic SDK for Rust I still own my code and can reuse it in my own projects. Is that correct?**

That is correct. The Individual Contributor License Agreement (CLA) v2.2 for the Anthropic SDK for Rust says it "does not change your rights to use your own Contributions for any other purpose." What you give is a license, granted to Anthropic, PBC and to recipients of software that Anthropic, PBC distributes. Apart from that license, you reserve all right, title, and interest in and to your Contributions. If you write a helper function and contribute it to the Rust SDK, the agreement leaves you free to use that same function elsewhere.